**Q: A colleague insists MCP tool names have to be lower-kebab-case. I've seen capitals and underscores in the wild, though. Who's right?**

Going by SEP-986, you are. This Model Context Protocol (MCP) proposal, created on 2025-07-16, acknowledged that lower-kebab-case is common but deliberately allowed more, because many tools and clients use uppercase letters, underscores, dots and slashes for namespacing or clarity. Its character set (a-z, A-Z, 0-9, `_`, `-`, `.` and `/`) was based on patterns used in major clients such as VS Code and Claude, and it lines up with common conventions in programming and APIs. So `DATA_EXPORT_v2` is one of its valid examples. SEP-986 is a Final historical record, so settle any remaining dispute with the current MCP specification and changelog.